`allowedEgressHosts` is the configuration setting that holds the list of allowed hosts in Claude Desktop on third-party (3P). Its earlier name was `coworkEgressAllowedHosts`, so a configuration may contain either one. In the Enterprise Admin Console, the list is under **Organization settings > Desktop 3P > Capabilities > Allowed egress hosts**. The servers on it are among those to check before the security change announced by the notice "Claude may stop connecting to some older servers".